Shipping carelessly can cause harm, and so can waiting; one Claude marketplace plugin sets these against each other in its review. Its listing names "the harm of shipping carelessly weighed against the harm of waiting, and the work fitted to one person's hours" as the last items that the review covers. That plugin, made by Lex from SigmaStudioz, is What If the Lookout Built This.